After Claude Desktop has been moved from a cloud provider to Claude Enterprise, an administrator may find that Code sessions still run through the organization's Claude apps gateway. There are two ways this comes about. The first is a computer without any Claude Code managed settings whose user had signed in to the gateway from Claude Code. The second is a computer whose Claude Code managed settings still point at the gateway, either through a value for `forceLoginGatewayUrl` or through `forceLoginMethod` with the value `"gateway"`.